A run of `setup init`, from the MCP tunnels setup component on Claude Platform (research preview), proceeds in this order:

1. It attaches to an existing tunnel, or creates one when no tunnel ID is supplied.
2. It generates a certificate authority (CA) and a server certificate.
3. It registers the CA.
4. It retrieves the tunnel token.
5. It writes all outputs to the destination given by `--output`.